A food magazine's editors use Claude to draft blurbs for the annual awards issue, and the winners list should stay with three editors until publication. The developer uploaded it without creating a workspace, reasoning that other staff were each added to their own team workspaces.

That reasoning fails for the Default Workspace. Every service account, and every user whose organization role allows API access, can use the Default Workspace in addition to whichever workspaces they were added to. Since any API key with access to a workspace can access any Files API file uploaded there, the list is open to all of them.

Files that must stay separate need a workspace of their own, accessed only with keys scoped to that workspace. The developer creates an awards workspace, uploads the list there with such a key, and deletes the copy in the Default Workspace.